**Does a trailing slash make it a different server?**

Elena's bookkeeping connector publishes `https://mcp.example.com` as its production `resource` and also has a staging server. A customer's token says `https://MCP.example.com/`, and her plain string comparison refuses it.

The Resource check in Enterprise Managed Auth (Claude Team and Enterprise plans) ignores a trailing slash, host letter case and a default port, so that value should pass. Beyond those three, the match must be full. The check has two parts:

- Each value in the `resource` claim of the identity assertion, the signed JWT Claude presents, must match the `resource` that one of her MCP servers publishes. Staging counts.
- The token request's `resource` parameter (RFC 8707) must match a server the claim names. If there is no claim, it must match any of her servers.

Elena normalizes those three details and rejects a failed parameter with `invalid_target`.